**I'm adding "test your mic" and "test your speaker" buttons to a Zoom Video SDK app on Windows. Those calls are on `getAudioHelper()` with the other audio functions, aren't they?**

They aren't. Device tests have their own helper, reached with `GetAudioDeviceTestHelper()` on the root SDK object. Its name begins with a capital `G`, unlike `getAudioHelper()`, which handles things such as starting audio, muting and listing devices. The singleton hierarchy guide in the Zoom plugin (anthropics/knowledge-work-plugins) gives one call for the microphone test and one for the speaker test:

```cpp
sdk->GetAudioDeviceTestHelper()->startMicTest();
sdk->GetAudioDeviceTestHelper()->startSpeakerTest();
```